**Twelve client companies share our coding assistant, which is built on Claude Code. How many processes do we need to keep their usage attributed separately?**

You need one process for each company, so twelve if all of them are being served at once. Each company gets a user profile, Claude Platform's record for one end customer, and Claude Code sends its `uprof_` ID as the custom header `anthropic-user-profile-id`. A custom header applies to the whole process, which means that a process can carry only one customer's ID. The Claude Agent SDK works the same way.

Each process must use a credential from the organization that created the user profile. A claude.ai login isn't the right credential for this. On Amazon Bedrock, contact your account team instead.